**The elicitation fallback in `build-mcp-server`**

The fallback that Anthropic's `build-mcp-server` skill recommends for MCP elicitation is a plain text tool result. Elicitation normally lets a server show the user a native form mid-tool-call. When the client lacks that support, the tool returns text asking Claude to relay the question to the user and then call the tool again with the user's answer. The skill's TypeScript `delete_all` example ends with this return:

```typescript
// Fallback: return text asking Claude to relay the question
return { content: [{ type: "text", text: "Confirmation required. Please ask the user: 'Delete all items? This cannot be undone.' Then call this tool again with their answer." }] };
```